# `sdk.lib` and `sdk.dll` Compared in the Zoom Video SDK for Windows

Two similarly named files cause different failures in a Zoom Video SDK for Windows project. The build errors guide in the partner-built Zoom plugin's Video SDK skill (GitHub repository anthropics/knowledge-work-plugins) keeps them in separate folders and gives each its own fix.

| | `sdk.lib` | `sdk.dll` |
|---|---|---|
| Expected folder | `SDK/lib/` | `SDK/bin/`, alongside many other DLLs |
| Required action | Link it into the project | Copy it and the other DLLs to the output directory |
| Cause of failure | The SDK library is not linked | The SDK DLLs are not in the output directory |

When `sdk.lib` has not been linked, the error reads:

```
error LNK2019: unresolved external symbol "CreateZoomVideoSDKObj"
```

The remedy has two parts in Visual Studio. Add `$(SolutionDir)SDK\lib` to Additional Library Directories, and add `sdk.lib` to Additional Dependencies.

Missing DLLs produce a different message:

```
The code execution cannot proceed because sdk.dll was not found.
```

A post-build event, which is a command configured under Build Events in the project, fixes this by copying everything in `SDK\bin`:

```cmd
xcopy /Y /D "$(SolutionDir)SDK\bin\*.*" "$(OutDir)"
```

Copying all DLLs from `SDK\bin\` by hand is the alternative that the guide offers.

Both files appear in the guide's closing summary, which has four steps: "Include `<windows.h>` first, then `<cstdint>`, then SDK headers. Link `sdk.lib`. Copy DLLs to output. Implement all 80+ delegate methods." Linking is the second step and copying is the third. The delegate methods in the last step are those of the `IZoomVideoSDKDelegate` interface, and unused ones still need empty implementations.